The developer of a public question-and-answer chatbot wraps each Claude call in error handling and expects declined requests to land there. They never do. The call succeeds, and the app treats the result as an ordinary answer.

In the Claude Messages API, a declined request is reported through the `stop_reason` field with the value `refusal`. Safety classifiers return it in a normal HTTP 200 response, not as an error, so logic that watches only for failed calls misses it. The check belongs on the successful response, as in this Anthropic Python SDK example:

```python
client = anthropic.Anthropic()
response = client.messages.create(
    model="claude-opus-5-6",
    max_tokens=1024,
    messages=[{"role": "user", "content": "[Unsafe request]"}],
)

if response.stop_reason == "refusal":
    print("Claude was unable to process this request")
```

Inside that branch, the chatbot can show a clear message and consider rephrasing or modifying the request.